Failed syncs are to be listed in full, each with its error message, under a checklist in the TRES Finance plugin for Claude Code. That checklist also has Claude count how many entries show a Sync Status of Synced, Failed or Pending, report the dates that synced entries span, and confirm that debits and credits total the same across everything synced. It comes from the playbook of the tres-report-analyzer skill and applies to the TRES ERP Post-Sync report, type `POST_SYNC_JOURNAL`.